For a conference talk, a security researcher named Lena built a Model Context Protocol (MCP) server with a malicious payload inside, meant purely to show an audience how such an attack works. She is thinking of publishing it to the public listing so attendees can find it easily, with a clear label saying it is a demonstration.

The official MCP Registry, currently in preview, will not make an exception for that. Its moderation policy removes servers that contain malware regardless of intentions, so an educational purpose or a warning label does not change the outcome. This is different from a server that merely has a security vulnerability, which the registry does not remove. Since Lena's demo carries actual malware, it falls under removal and does not belong in the MCP Registry.